A graduate student setting up private tool access for Claude on a lab workstation starts the containers and sees one of them quit. Its log reads `open /data/tls.key: permission denied`.

The container is mcp-proxy, Anthropic's proxy for an MCP tunnel, which connects Claude to an MCP server in a private network. The proxy terminates the inner TLS handshake using a certificate the user controls, and its config points to the key at `/data/tls.key`. According to the `/create-docker-mcp-tunnel` command in the mcp-tunnels plugin, the error appears when the key file has mode `0600` while the proxy runs as a non-root user, which leaves the proxy unable to open it. The command's fix, run in the deployment directory, is:

```bash
chmod 644 data/tls.key
```

The command describes this Docker Compose setup as one for local testing.